An astronomy observation planner on `claude-fable-5-1` seems to rework calculations it reasoned through a few turns ago, yet every Claude API call succeeds. The developer wonders whether earlier thinking is going missing.

Reasoning can vanish without any error in five ways. Send the beta header `anthropic-beta: thinking-binding-controls-2026-08-01`, and four of them leave an entry in the response's `input_transformations` array:

- the setting `prefix_mismatch_behavior: "drop_block"`, which drops invalid thinking blocks
- a batch item
- a model switch
- a move to another account

The fifth is code that never sends thinking back to the API, and it leaves no entry even with the header. An empty array therefore doesn't settle the question. To catch this case, the developer inspects the outgoing request bodies and confirms that they hold `thinking` blocks from earlier turns.